# On-call runbook: a failed request that set `fallbacks`

**Scope.** This runbook covers requests that use server-side fallback, a beta on the Claude API and Claude Models on Google Cloud (Anthropic managed), sent with `server-side-fallback-2026-07-01`. The feature retries a refused request on another model and returns a single response.

**Step 1. Did a 400 come back?** An `invalid_request_error` that mentions `fallbacks` points to a configuration fault. A missing beta, an unpermitted model, a repeated entry, an overlong list and an unsupported entry field all arrive in this form. Route the alert to whoever owns the request builder.

**Step 2. Did a rate limit or overload error come back?** Retry from the client. The API switches models only after a safety classifier refuses, so capacity errors never start a fallback.

**Step 3. Is the response a refusal?** Open `stop_details` and `usage.iterations`, then work down this list:

1. Look for a `fallback_message` entry first, since it is the likeliest finding. It shows that a fallback model ran and also declined. Reword the request.
2. Check `recommended_model`. A name there identifies a model that was overloaded or rate limited. Send the request straight to that model, or get its rate limits raised.
3. Check the refusal category. Some categories are excluded, and the API never retries them.
4. Check for a schema. Certain requests with structured outputs or strict tool use receive no fallback.
5. Check whether the response was streamed. If the refusal landed while a tool-use block was still open, no retry took place. Send the retry yourself and redeem the fallback credit.

**Step 4. Record the outcome.** Note which step matched, and attach `stop_details` to the ticket.